Every change to a furniture retailer's support bot is reviewed by hand for one risk: a new line of code that alters something already sent to Claude. Reviewers miss indirect cases, such as a plugin that grows the tool list. The bot runs on Claude Fable 5.1 via the Claude API and handles three kinds of traffic: order tracking, returns and assembly help.

The API can do this checking in CI. With preserved thinking, a `thinking` block's `signature` records the prefix (the `system` prompt, `tools` and earlier messages), and the API requires a match on replay. Setting `prefix_mismatch_behavior` to `"error"` makes a mismatch fail the request with a 400. The team keeps one multi-turn capture per traffic class, three in total, and replays each in CI with `"error"` set. A newly introduced prefix edit then fails the build. Production gets `"error"` only if no measured cause remains unfixed.